Engineers on a noisy factory floor join a daily video call and miss half of what is said. Marek, who writes their Linux client, wants spoken words to appear as text while people talk.

Real-time speech-to-text in the Zoom Video SDK for Linux comes from the Live Transcription Helper (`IZoomVideoSDKLiveTranscriptionHelper`), described in the singleton-hierarchy guide of the partner-built Zoom plugin (anthropics/knowledge-work-plugins). Marek gets it from the SDK singleton, `video_sdk_obj`, and checks permission before starting:

```cpp
IZoomVideoSDKLiveTranscriptionHelper* trans = video_sdk_obj->getLiveTranscriptionHelper();
bool canStart = trans->canStartLiveTranscription();
if (canStart) {
    trans->startLiveTranscription();
}
```

`canStartLiveTranscription()` returns a plain `bool`, unlike the recording and live-stream checks, which return `ZoomVideoSDKErrors`. When the call is over, `stopLiveTranscription()` stops the feature. The text itself arrives through a callback: Marek implements `onLiveTranscriptionMsgInfoReceived()` in the delegate, the object that holds his event callbacks.